A growing footprint, a better sense of which terminations carry real risk, and shifting reporting lines each point to a different setting in Anthropic's employment-legal plugin. Adding employees in new places means updating the jurisdiction list. Separating genuine risk from noise means tuning the high-risk termination flags. New reporting lines mean revising the escalation matrix. That these are the three most frequently adjusted settings is the claim of the plugin's setup skill, `cold-start-interview`, in the claude-for-legal GitHub repository.